**`auth.denied` with `invalid_token` on `/v1/logs` or `/v1/metrics` in Claude apps gateway**

Audit entries of `auth.denied` with `reason: invalid_token` for `/v1/metrics` or `/v1/logs` indicate that the Claude apps gateway telemetry relay received an `Authorization` header other than the session token from a Claude Desktop session. Inspect that machine's managed settings. If Desktop bundles a Claude Code version earlier than v2.1.307, the header can come from `OTEL_EXPORTER_OTLP_HEADERS` or a per-signal form of it, and deleting that variable is the fix. The other cause is a helper whose header Claude Code sends to the relay, fixed by taking `otelHeadersHelper` out of the settings.